A city transit app summarizes service alerts with Claude through Google Cloud. Two people need access to the tracing setup: a platform engineer who will connect the monitoring tool, and an analyst whose script only lists where traces are going. The team lead has to decide what to grant each.

On Claude Models on Google Cloud (Anthropic managed), the IAM role determines what a person can do with OpenTelemetry destinations, the entries that tell the API which OTLP endpoint receives spans and how to authenticate with it.

| IAM role | What it allows |
| --- | --- |
| `roles/claude.admin` | Open the Claude Console, add destinations, change destinations |
| `roles/claude.user` | View destinations with the API |

The platform engineer needs `roles/claude.admin`. For the analyst's read-only script, `roles/claude.user` is enough.